Halfway through a budget call, a director at a restaurant-reservation platform asks what the latest automated review of agent sessions cost. The engineer on the call starts digging through the inference provider's usage records, trying to separate review calls from everything else.

Self-hosted Claude Managed Agents displays this number directly. Risk detection, the feature that runs checks over agent sessions, has a **Risk detection** page, and administrators see the last completed check's cost there. The engineer, or a colleague who is an administrator, can open that page and read the figure aloud. It describes the most recently completed check, which may be the first check covering the last 28 days of sessions or a daily check covering new and changed sessions. The charge itself still comes from the server's inference provider.